`ANTHROPIC_PROFILE` is an environment variable that names a profile, or stored sign-in, for Claude's `ant` CLI, as the `--profile` flag does. A sign-in that names a profile in either way makes it the active profile. Commands that name no profile, sign-ins among them, use the active one. Until you make another profile active, that is `default`. To check which one is active, list them and look for the asterisk:

```bash
ant profile list
```